**Deciding whether and how to use the pitch-deck skill**

The pitch-deck skill belongs to the pitch-agent plugin in Anthropic's anthropics/financial-services GitHub repository, at `plugins/agent-plugins/pitch-agent/skills/pitch-deck/SKILL.md`. It populates investment banking pitch deck templates with data from source files. Three questions settle how it applies to a request.

*Is the request in scope?* The skill fits when a user supplies a PowerPoint template to fill in, has Excel or CSV data to place on slides, or needs data moved into existing slide layouts. Creating a presentation from scratch is outside its purpose.

*Have the reference files been read?* The skill tells Claude to read all four at the start of the task instead of waiting for a problem to appear:

- `formatting-standards.md` covers text, bullets, tables, charts and alignment.
- `slide-templates.md` guides content mapping for common slide types.
- `xml-reference.md` holds PowerPoint XML patterns for tables, shapes and arrows.
- `calculation-standards.md` gives financial formulas for verification, such as CAGR and consensus.

*Which type of task is it?* The skill distinguishes three:

- If an empty template needs source data, Claude follows the Template Population Workflow.
- If the slides are already populated and need edits, Claude extracts the current content, modifies it and revalidates.
- If existing slides have formatting problems, Claude applies targeted fixes from the skill's "Common Failures" table.

The first branch leads to a workflow of five phases: extract and validate source data; map content to template sections; populate slides with proper formatting; validate, fix and repeat until clean; and carry out final verification.